**Is the Claude Managed Agents webhook payload flat? I'm defining typed models for it and put `session_id` and `workspace_id` at the root.**

It is nested, so you need two layers. The outer object, called the envelope, carries `"type": "event"`, the event's `id` and `created_at`, plus a `data` object. Everything specific to what happened is inside `data`: the event kind in `data.type`, the resource ID (`data.session_id` for a session), `data.organization_id` and `data.workspace_id`. Move those fields into an inner model. The session payload also includes `data.id`, but it is deprecated, so don't build on it. If you use the Python SDK, `client.beta.webhooks.unwrap()` verifies the signature and returns the parsed event, and you reach the inner part through `event.data`.